**Does attaching an MCP server through a system message change which data retention terms apply?**

The MCP connector's terms still apply. On the Claude Messages API, any request that uses the MCP connector keeps that connector's data retention terms. This holds when the server is brought in partway through a conversation with the beta method, where you list it in `mcp_servers` and append a `role: "system"` message whose `tool_addition` block defines an `mcp_toolset`. That method uses the headers `inline-tools-2026-09-15` and either `mcp-client-2026-09-15` or `mcp-client-2026-11-21`. Introducing the toolset in a message instead of in the `tools` array doesn't make it anything other than an MCP connector request.